Months after finishing a PTO draft, an in-house attorney at a biotech company learns the firm is hiring in a new state. She asks whether the draft still covers everyone, and what happens after sign-off. The `policy-drafting` skill in Anthropic's employment-legal plugin (anthropics/claude-for-legal) covers only the jurisdictions in the company's footprint, the states and countries where it has employees, so it should be re-run when that footprint expands. It has two other stated limits. It does not approve the policy, since it drafts and a human approves. It does not roll the policy out, since communicating to employees is an HR workflow. Once the policy is approved, the work hands off to the handbook-updates skill, which diffs it against the current handbook and flags what changes.